**Chats, files, and typed text do not appear in the Claude for Government audit feed**

An administrator who wants to read users' conversations with Claude, fetch their files, or see the text they typed will not get any of it from the feed at `/gateway-api/v1/compliance/activities`. What arrives there is limited to governance and audit events, with types like `user.signed_in`, `user.role_changed`, and `api_key.created`. The endpoint with this scope is the Claude for Government Compliance API.